**Q: Webhooks in Claude Managed Agents: what do I need to build?**

Plan for two tasks. The first is registering a webhook endpoint with Claude Managed Agents. The second is HMAC signature verification, which your receiving code performs on the deliveries that arrive at the endpoint.

Registration is therefore only part of the job, and the handler needs its verification step too. Two further topics shape the handler's design: the supported event types and the delivery semantics. Both are documented with registration and signature verification at `https://platform.claude.com/docs/en/managed-agents/webhooks.md`. Webhooks also show up in self-hosted sandboxes, which cover webhook-driven wake.